`anthropic_beta_vault_credential`, a resource in the Anthropic Terraform provider (beta), takes its secrets through write-only arguments such as `token_wo` and `secret_value_wo`. Write-only means that Terraform sends the value to the API but never stores it in state or plans. A variable that supplies one of these arguments should be declared with `ephemeral = true`, as in this declaration:

```hcl
variable "service_token" {
  ephemeral = true
}
```